The throttle in a log-analysis service is home-made: it tracks Claude API calls against the account's rate limits and hands the slot back whenever a call returns no answer. During a busy scan of intrusion logs, many calls come back empty and the service hits its limits sooner than the throttle predicted.

Those empty replies are refusals, which are HTTP 200 responses with `stop_reason` set to `refusal` because a safety classifier declined the request. A refused request counts against your rate limits. Billing makes no difference here: a refusal that is charged and one that isn't both count. The throttle should stop returning slots for refused calls. If the service also uses client-side fallback (a beta SDK setting that retries on another model), its plan should allow for each retry being another request.